**Q: We keep short records of each architecture decision. Can Claude write one, or check one that somebody else wrote?**

Both. Those records are known as architecture decision records, or ADRs, and Claude's Engineering plugin includes a skill for them called /architecture. It either creates an ADR or evaluates an existing one, so you can use it on a decision you are writing up or on a record a colleague drafted. The same plugin has a separate skill, /system-design, which designs systems, services and architectures and is structured to fill an RFC template. Reach for /architecture when the artifact is an ADR and for /system-design when you want a design doc or RFC.